An agent runs without you directing each move, so it helps to see exactly what it will do. After building one with Claude, such as an agent that sends a weekly report on your field, you can have its process split into granular steps, each showing what goes in and what comes out. The thing to ask Claude for is a diagram of the agent's workflow, a request that closes lesson 29 of AI Fluency for Scientists (beta) on Claude Academy.